**Q: What does the Claude connector analytics call return, and do I have to send a version header?**

Get Connector Usage (`GET /v1/organizations/analytics/connectors`), a beta analytics endpoint of the Claude API, accepts `anthropic-version` as an optional string header. The response holds a `data` array of `BetaAnalyticsConnectorActivity` rows, and each row carries the usage metrics for one connector. The endpoint is available to organizations on a Claude Enterprise plan and needs an API key with the `read:analytics` scope. This request includes the optional header:

```bash
curl https://api.anthropic.com/v1/organizations/analytics/connectors \
    -H 'anthropic-version: 2026-10-21' \
    -H "Authorization: Bearer $ANTHROPIC_API_KEY"
```